**Usage endpoint and cost endpoint: two routes to a per-profile report**

Both the usage endpoint and the cost endpoint of the Usage and Cost Analytics API can return results split by customer for an app on Linked billing (Claude Platform OAuth, in beta). The request needs two things. Its grouping names `user_profile_id` and nothing else, and it contains no `time_bucket_width`. Set up that way, a row in the response stands for a single user profile, the record that your organization keeps for a customer. Profiles without usage in the time range are not listed.